An events coordinator is wary of handing her repeated tasks to something built during a conversation with Claude. If a step turns out to be wrong two months later, will she be able to see what was set up and correct it?

For the Make plugin, the Claude marketplace listing answers this directly. The plugin turns recurring work into Make automations and AI Agents that keep running in the cloud, and the listing states: "Everything stays visible in Make's visual landscape, so you can inspect and change it anytime."

Going by that statement, what she builds through the plugin remains on view in Make. When she suspects a faulty step, she can look at the automation or AI Agent in Make's visual landscape, inspect it, and change it, whether that is on the first day or months afterward.